A film festival's submission-sorting tool now runs under the festival's own encryption key on Claude Platform. The developer who administers the organization has two questions: does the key cover the staff's own login details, and can she hide the button that lets them send comments to Anthropic from the Claude Console?

The answer to both is no. Under customer-managed encryption keys (CMEK), account data for the organization's users, including names, email addresses, and profile pictures, is still encrypted with Anthropic's key. So are the ratings and comments that members send with the Claude Console **Feedback** option, and no setting turns that option off.

Sending feedback is each member's choice. What she can do is tell the staff that anything submitted through **Feedback** is stored under Anthropic's key.